`unrestricted` is the Claude Managed Agents environment networking mode that serves as the alternative to `limited` when a job's sites cannot be listed in advance in `allowed_hosts`. It grants full egress, meaning outbound network access, to the whole sandbox and not just to the `web_search` and `web_fetch` tools. Secrets and sensitive files should be kept out of a sandbox in this mode. TypeScript code configures environments through the beta method `client.beta.environments.create`.